**I remember these sandboxes being bare Python with maybe numpy. Is there enough for a regression, a heatmap and some SQL?**

Yes, Claude's code execution tool covers all three with what's pre-installed. For the regression and other analysis, the container has pandas, numpy, scipy, scikit-learn and statsmodels, with sympy and mpmath for math. Charts such as your heatmap can use matplotlib or seaborn. For SQL, sqlite is available as a command-line tool.

The Python utilities tqdm, python-dateutil, pytz and joblib are included as well. Other command-line tools include rg (ripgrep), fd, bc, unzip, unrar and 7zip. Because the container has no internet access, Claude can't add packages beyond the pre-installed ones at runtime.